The Mixpanel plugin is listed in the Claude marketplace, where it carries the label "Anthropic verified". It supplies Mixpanel skills for AI coding agents, and its listing names five areas that those skills cover: analytics, dashboards, experiments, lexicon, and tracking implementation. The skills are aimed at coding agents, so the plugin is the marketplace entry that brings Mixpanel work in these five areas to such an agent.